**Q: I import goods with a 120-day lead time. The safety buffer is half the lead time, so the inventory-planner skill would give me 60 days, right?**

No, it would give 30. The inventory-planner skill in Anthropic's small-business plugin compares days of cover (how long stock on hand and on order will last) against lead time plus a safety buffer. The default buffer is 7 days or half the lead time, whichever is larger, capped at 30 days:

```
buffer = min(30, max(7, lead_time_days ÷ 2))
```

The cap matters on slow imports like yours, where a 120-day lead time would otherwise produce that 60-day buffer. The skill holds that past 30 days the right answer is "ordering more often, not ordering more."